Extended thinking and adaptive thinking are two distinct thinking modes on Claude Platform. Extended thinking is the manual mode found on earlier Claude models and is controlled through `budget_tokens`. Adaptive thinking hands the decision about how much to think to the model, with the effort parameter steering it. Claude Fable 5.2, Claude Mythos 5.2, Claude Opus 5.6 and Claude Sonnet 5.6 have adaptive thinking always on, and Claude Haiku 5.5 has adaptive thinking as well.